A new administrator at a design studio has inherited a Claude Tag setup from a colleague who moved to another team. Before touching anything, he wants to see which websites that colleague opened up or shut off, and which rules were created most recently. List Bundle Domains, a beta organization endpoint of the Claude API, gives him that view. A Bundle Domain is a rule in a Claude Tag Bundle that allows or blocks requests to a host, and this call lists the hosts that one Bundle allows or blocks:

```
GET /v1/organizations/claude_tag/bundles/{bundle_id}/domains
```

He fills in the `bundle_id` of the Bundle he is reviewing. The results come newest first by `created_at`, so the rules created last appear at the top and the oldest ones come at the end. Allowed hosts and blocked hosts both appear in the list.